**Questions and answers about Pelanor and Claude**

**What does Pelanor sell?**
Pelanor, a small European software company, offers an AI-powered FinOps platform for understanding cloud costs. Built on the Claude Platform, it replaces manual analysis with real-time natural language conversations, so enterprises can understand their spending instantly.

**Why did Pelanor pick Claude?**
The company evaluated multiple AI models before making Claude the platform's foundation. In Pelanor's evaluation, Claude 3 Opus performed better than other leading models at following instructions, comprehending schemas, using tools optimally and integrating with structured enterprise workflows.

**Do Pelanor's own staff use Claude?**
Yes. Anthropic's case study of the company reports that Pelanor has used Claude.ai across the organization since launch. It also reports universal adoption of Claude Code across the development team within days of that product's release.

**How much do the Claude-powered features matter commercially?**
The case study puts their share at 40-50% of Pelanor's new business, or nearly half. That figure is based on what prospects prioritize during evaluations.

**Was Pelanor planning to use a single model for everything?**
No. Agent Composer, Pelanor's feature for creating custom cost monitoring in plain English, was planned around more than one. Claude Opus would handle complex workflow creation, and faster models like Haiku would then handle real-time execution.